A pane that opens on request, and not automatically after every turn, is what distinguishes one finished Claude Code plugin from the idea it came from. In the idea, the pane of edit diffs appeared by itself once a turn ended. In the built version, a single line above the prompt offers the replay, and typing `/replay` or pressing the Replay button brings up the pane. This iteration is recorded in the README of the Replay Theater mod.